**Signed in to a site in Firefox, signed out where Claude browses**

Hana is logged in to a journal database in Firefox on her Windows PC. She asks Claude Desktop to collect abstracts for her thesis, and the side panel shows the database's login screen as if she had never visited.

That panel is Claude's built-in browser, and it is separate from her own browser. Her Firefox logins aren't visible to Claude there unless she decides to import them.

To bring one over, she opens the panel's **⋮** menu, selects **Import cookies**, chooses Firefox (the only import source on Windows), clears the sites she doesn't want, since all start selected, and confirms. She can also just sign in on the site. On Team and Enterprise plans an owner can turn import off. Any imported or saved login stays available to Claude for future tasks on that computer.